**Q: OpenTelemetry resource attributes in Claude Desktop: supported? What's the key?**

They are supported through `otlpResourceAttributes`, an MDM key of type `object` that holds OpenTelemetry resource attributes. Claude Desktop v1.5354.0 added it on 2026-04-29. That name is the one for plist or registry deployment. If you configure the app with a local file or with bootstrap remote configuration, write the setting in JSON as `otlp.resourceAttributes`:

```json
{
  "otlp": {
    "resourceAttributes": "<object>"
  }
}
```

Replace the placeholder with an actual object. The key came later than `otlpEndpoint`, `otlpProtocol` and `otlpHeaders`, which belonged to the baseline configuration listed under v1.3036.0 (2026-04-16).